**Briefing: the self-hosted Agent Proxy for Claude Code**

*What was announced.* On December 18, 2026, Anthropic announced in its changelog that the self-hosted Agent Proxy for Claude Code was available in beta.

*What it is for.* The proxy serves organizations whose Claude Code sessions run on self-hosted runners, meaning runners that the organization hosts itself. With the Agent Proxy in place, those sessions can use the organization's internal APIs and tools without being given the credentials of the organization's services.

*Who can use it.* The beta is for eligible Team and Enterprise organizations that run Claude Code on self-hosted runners. It has one further prerequisite, which is that Claude Tag must be set up. Anthropic directs organizations to the setup docs to get started.

*What still leaves the network.* "Self-hosted" describes where the proxy runs, which is the organization's own network. It does not mean that everything about a session stays there. Anthropic states that some session data still reaches Anthropic, and that this data includes request details that can contain cookies or API keys. Keeping service credentials away from sessions and keeping session data inside the network are therefore separate matters: the Agent Proxy is offered for the first, and Anthropic's announcement warns that some data is sent out.